Claude Fable 5 improves on Claude Opus 4.8 in long-horizon autonomy and in first-shot correctness. Long-horizon autonomy means sustaining productive output over extended periods: Claude Fable 5 completes goal-directed runs lasting multiple days and retains its instructions well across long, complex tasks. First-shot correctness applies to complex problems that are well specified. Early testers reported that systems which once needed days of iteration were implemented in a single pass.